After downloading a chat attachment, an archivist's script computes a checksum that fails to match the one in the file's description, and she needs to know which value to trust. The Claude Compliance API provides two hashes. The `md5` field in chat file metadata is the lowercase hex MD5 of the file's preferred downloadable variant as recorded at upload time, and it is null when no stored hash is available. The download endpoint, `GET /v1/compliance/apps/chats/files/{claude_file_id}/content`, also sets a `Content-MD5` header, base64-encoded per RFC 1864 and computed over the exact bytes served.

When the two disagree, the header is authoritative, so she verifies her download against `Content-MD5`. Because one value is hex and the other base64, she has to convert them to the same encoding before comparing them.